m3-foundation is the component of the Infor Industry AI for Claude plugin that serves any role. It answers single Infor M3 questions and actions, and it gets new users started with Infor Industry AI. Among the things it explains are the meanings of statuses, action messages, warning codes and credit-stop codes.